**How to remove a spend limit with curl (Claude API, beta)**

These steps use Delete Spend Limit, a beta organization endpoint of the Claude API.

1. Check that the limit can be deleted here. A Claude Enterprise organization can delete per-user overrides only. A Claude Console organization can delete organization and workspace limits (an early access preview) but not its `usage_tier` limit.

2. Put the ID of the Spend Limit in the shell variable `SPEND_LIMIT_ID`. This string fills `spend_limit_id`, the single path parameter, at the end of the URL.

3. Put the API key in `ANTHROPIC_API_KEY`. The key travels as a Bearer token in the `Authorization` header.

4. Send the request:

```bash
curl https://api.anthropic.com/v1/organizations/spend_limits/$SPEND_LIMIT_ID \
    -X DELETE \
    -H 'anthropic-version: 2026-10-21' \
    -H "Authorization: Bearer $ANTHROPIC_API_KEY"
```

The `-X DELETE` flag sets the HTTP method. The `anthropic-version` header takes a string and is optional for this endpoint; the command above sends `2026-10-21`. The double quotes around the `Authorization` header let the shell expand the key variable.

5. Read the reply. Success is HTTP 200 with a JSON object of three fields, shown here with placeholder values:

```json
{
  "id": "id",
  "spend_limit_id": "spend_limit_id",
  "type": "spend_limit_deleted"
}
```

The `type` field is always `"spend_limit_deleted"`, and `spend_limit_id` names the limit that was just deleted. The third field, `id`, is deprecated, so take the identifier from `spend_limit_id`.